**Archiving a Managed Agents thread from the shell with AWS credentials**

Someone with AWS credentials in environment variables can archive a Claude Managed Agents thread on Amazon Bedrock with one command. After setting `AWS_REGION`, `SESSION_ID`, `THREAD_ID`, `AWS_ACCESS_KEY_ID`, `AWS_SECRET_ACCESS_KEY` and `AWS_SESSION_TOKEN`, they run:

```bash
curl https://bedrock.$AWS_REGION.amazonaws.com/anthropic/v1/sessions/$SESSION_ID/threads/$THREAD_ID/archive \
    -X POST \
    -H 'anthropic-version: 2026-10-21' \
    -H 'anthropic-beta: managed-agents-2026-04-01' \
    --aws-sigv4 "aws:amz:$AWS_REGION:bedrock" \
    --user "$AWS_ACCESS_KEY_ID:$AWS_SECRET_ACCESS_KEY" \
    -H "x-amz-security-token: $AWS_SESSION_TOKEN"
```

The `--aws-sigv4` option signs the request for the `bedrock` service in the chosen region. The beta endpoint being called here is Archive Session Thread.